Staff at an architecture practice keep asking in claude.ai for the same connector, and Devon, an owner of their Claude Enterprise organization, has already decided against it. He wants the asking to stop for good, without a calendar reminder to renew anything. A Connector Request Block fits, since it stops members from asking for one directory connector. It can be set in three ways: with the Set Connector Request Block endpoint, by denying a Connector Request with `block`, or by an owner declining the connector with a block in claude.ai. As an owner, Devon can take the third route with no code. However it is set, the block does not expire. The endpoints belong to the beta Connectors API, available only to Claude Enterprise organizations without HIPAA readiness enabled.